A REQUIRED update is the more serious of two gap labels in the policy-monitor skill of the privacy-legal plugin, found in the GitHub repository anthropics/claude-for-legal. The skill applies it in sweep mode, when it compares saved outputs such as privacy impact assessments against the privacy policy. A gap is REQUIRED in either of two cases: the policy makes a commitment that the reviewed output contradicts, or the processing is occurring and the policy has no coverage of it at all. The skill's reasoning is that not updating creates a material misrepresentation.